**Q: If I require signed extensions in Claude Desktop on 3P, our plugins' signed .mcpb bundles keep working, don't they?**

They don't. `isDesktopExtensionSignatureRequired`, shown in the app as "Require signed extensions", makes Claude Desktop on 3P (third-party deployments) reject desktop extensions that are not signed by a trusted publisher. Setting it to `true` has a second effect: every plugin's `.mcpb` bundle is stopped, and a signature does not exempt a bundle.

Check your hooks before you enable it. Hooks continue to run, but they have no way to check actions through a stopped server, and those actions go ahead by default. The key is a boolean with the default `false` and has been available since version 1.2581.0.